**Giving a renovation its own place in Claude**

Dev is remodeling his kitchen, and his conversations with Claude about cabinets, tile and scheduling are mixed in with everything else he asks. He wants one spot where the renovation conversations live together.

A Claude project does this. It holds a set of chats along with a knowledge base of uploaded material, and projects are available to all users, with free accounts limited to five. Dev creates one in three steps:

1. He hovers over the left side of his account and clicks "Projects." Going straight to claude.ai/projects works too.
2. He clicks "+ New Project," which is in the upper right corner.
3. He enters a name and a description. Claude does not have access to these two details.

After setup, Dev can start new chats with Claude from inside the project.